Best-effort mode changes how the Claude API treats fallback credits on Messages API requests from a `limited` Claude Managed Agents sandbox (beta, header `managed-agents-2026-04-01`). Outside that mode, an attempt to redeem a fallback credit from such a sandbox is rejected with a 400 error. In best-effort mode the API does not send that 400, and a retry that has no appended assistant message is charged the normal price.